**Q: Minimum reading before I put savings numbers on a Claude API cost pass?**

Two pages are mandatory before anything is sized: Anthropic's platform guide "Optimizing for cost and intelligence" and the Pricing page. Fetching them is a required step of the cost-optimization workflow, and for measured figures the fetched page wins over any figure quoted in the workflow's own guidance.

The cookbook "Cost optimization on the Claude API" and the Usage and Cost Analytics API docs can wait. Pull those in when you need the full write-ups or the schemas. One conditional addition applies: if a lever in your plan edits conversation history, `system`, or `tools`, the Preserved thinking page also becomes required.